Public Holdings, a connector that brings a Public investment portfolio into Claude, is presented in its Claude marketplace listing as a way to invest without moving between apps. The listing tells users: "Bypass the friction of switching apps, and execute your entire investing strategy with simple prompts in plain English." This is the listing's own claim about the connector.